**Worked example: closing a period with the Breezing connector**

Suppose a finance team keeps its ledger in QuickBooks Online and tracks crypto activity in Breezing, a crypto accounting product whose connector lets Claude operate on Breezing data. The sequence below is one possible order of work, built from actions that the connector supports.

**Categorizing.** The accountant asks Claude to categorize the period's crypto transactions. Claude does this by assigning accounts from the team's own chart of accounts, the list of ledger accounts that the business uses. Where a pattern recurs, Claude can create a rule and apply it. It can also group trades and internal transfers.

**Calculating and reporting.** Next, Claude starts the balance and net gain or loss calculations and generates token and account reports. The connector's calculation and reporting tools include:

```
balances_calculate
balances_get
ngl_calculate
reports_create_account
reports_create_explorer_balances
reports_create_token
```

**Syncing.** Claude can trigger the sync to the accounting platform. For QuickBooks Online the tools include `qbo_sync`, `qbo_accounts_create`, `qbo_accounts_refresh`, `qbo_classes_refresh` and `qbo_entities_refresh`. A team on Bexio would instead look to `bexio_sync` and `bexio_accounts_refresh`.

**Locking.** Once the period is closed, the accountant can have Claude lock it, because locking closed periods is among the connector's actions.

The accountant stays involved throughout. According to the Breezing listing in the Claude marketplace, each tool that changes data carries a flag, so Claude asks for the user's confirmation before writing.